**Can fallback credit always cancel the cache cost of a retry?**

*An experienced developer:* My prompts are long and cached. I heard fallback credit covers the extra cost when my code resends a refused Claude API request to another model. Does that hold everywhere?

*Answer:* Only on some models. Start with why the cost exists: the second model's prompt cache is cold, so the retry writes your prompt into that model's cache, and the write costs money. Fallback credit lets you avoid that cost, but it works by redeeming a token, and it applies only on models that return one. Where a token comes back, redeem it. Where none does, budget for the cache write whenever a request with `stop_reason: "refusal"` moves to a different model.